# A pairing session: "Why hasn't this thread gone idle?"

Two developers look at a Claude Managed Agents (beta) session with async tools, where the agent's tools run as calls inside scripts.

**Ines:** We got a `billing_error` on the primary thread, and calls are still happening.

**Tomas:** That stop lets new calls run, and your next message leaves the scripts open. You may see denials, because the `auto` permission policy can deny a call on account of the error.

**Ines:** If I send nothing, when does it idle?

**Tomas:** Once every script has ended or needs an answer, except for an error that comes as a thread starts to run again. A call waiting on you gives `requires_action`. With no script open you get the stop's own reason, like `budget_reached` or `retries_exhausted`, though a refusal can give `end_turn`.

**Ines:** Could it hang?

**Tomas:** For a while. After a non-budget stop, the server can pause scripts when the agent has lots of unread output. Unless a call waits on you, the primary thread then stays `running` until your message or interrupt. A few hours without either brings a `session.error` and an idle with `retries_exhausted`.

**Ines:** And on our subagent's thread?

**Tomas:** The server ends paused scripts there. It does that on the primary thread as well after an `exhausted` error from outside a model request, meaning a `session.error` whose `retry_status` type is `exhausted`. Also, after any stop but the budget, the next message to a subagent's thread ends scripts.

**Ines:** All of them?

**Tomas:** Only if the message arrives before the thread idles, and a script waiting only on you stays open. An error as the thread starts running again falls outside that rule.